A greenhouse-automation startup is giving Claude access to its climate-control MCP server. Reviewing the provisioning command, the developer deletes the argument that holds the API address, reasoning that the tool must already know where Claude's API lives.

It needs to be told. For MCP tunnels on Claude Platform (research preview), `setup init` treats the Claude API base URL as required, with no default value. The command registers a CA and retrieves the tunnel token, and it takes the address from one of two places: the `--api-url` flag or the `API_URL` environment variable.

```bash
docker compose run --rm setup init --api-url <claude-api-base-url> --output dir:/path
```

The flag can be dropped only when `API_URL` is set in the environment where `setup` runs. The other subcommand, `setup renew-cert`, makes no API calls and has no such flag.